Each `usage` field has an expected shape in a healthy multi-turn loop with Claude prompt caching:

- `cache_read_input_tokens` covers the whole prior prefix and grows from one turn to the next.
- `cache_creation_input_tokens` is roughly the previous assistant output plus the newly appended input, which is small relative to the conversation.
- `input_tokens` is just the tail after the last breakpoint, the point up to which the prompt is cached.

Comparing consecutive Claude API responses against this list shows whether the loop caches well.